**Forum thread: "My Claude Opus 5.5 agent loop costs more per turn than I expected"**

**Original post.** My agent resends about 40,000 tokens of context on each turn through the Claude API. Late in the loop, `cache_read_input_tokens` is close to zero and `input_tokens` holds nearly everything. Is that normal?

**Reply 1.** No. In an agent loop, cache reads should make up most of the input. When `cache_read_input_tokens` is small against `input_tokens` plus `cache_creation_input_tokens`, check two things: whether prompt caching is engaged, and whether your prefix is identical from one request to the next.

**Reply 2.** Here is the price gap on Claude Opus 5.5. Uncached input lists at $4.00 per million tokens and cache reads at $0.20, a 0.05x multiplier. Your 40,000 tokens cost $0.16 uncached and $0.008 as reads. Don't reuse 0.05x for another model, since the multiplier varies by model.

**Original poster.** Once caching works, how do I price the writes?

**Reply 3.** `usage.cache_creation` breaks them out by duration. Multiply `ephemeral_5m_input_tokens` by 1.25x the input price and `ephemeral_1h_input_tokens` by 2x, which makes your 40,000 tokens $0.20 or $0.32 to write on Claude Opus 5.5. The object can be empty, so guard it in Python:

```python
cache_writes = response.usage.cache_creation
writes_5m = cache_writes.ephemeral_5m_input_tokens if cache_writes else 0
writes_1h = cache_writes.ephemeral_1h_input_tokens if cache_writes else 0
```

**Reply 4.** One warning for long loops: if you turn on compaction or the advisor tool (beta), the top-level `usage` numbers leave tokens out, because some appear only under `usage.iterations`. Total your cost across those iterations, and bill any `advisor_message` entry at the advisor model's rates rather than your main model's.